A graduate student, Amara, has a Claude API key and a LlamaIndex notebook, and she keeps hunting for the place to paste the key when she creates the model object. She wonders whether it belongs among the constructor arguments.

In the Claude Cookbook's LlamaIndex ReAct agent tutorial from March 2024, the key travels through an environment variable named `ANTHROPIC_API_KEY`. The Python setup cell sets it with `os.environ` before the model is created:

```python
import os
os.environ["ANTHROPIC_API_KEY"] = "YOUR Claude API KEY"

from llama_index.llms.anthropic import Anthropic
llm = Anthropic(model="claude-opus-5-5")
```

Amara replaces the placeholder text with her own key. The tutorial's `Anthropic(...)` call then carries only the model name, Claude Opus 5.5 in this case, because the key was already placed in the environment earlier in the notebook.